An embedded Zoom meeting needs a real DOM container before the join call runs. The example in the "Custom Meeting UI (Web)" guide of the Zoom plugin for Claude supplies one through `zoomAppRoot: document.getElementById('meetingSDKElement')`, alongside `language: 'en-US'`, `patchJsMedia: true` and `leaveOnPageUnload: true`. All four options go into a single object passed to `client.init`, the initialization method of the Meeting SDK Component View client, which the example awaits ahead of `client.join`.